**Q: My worry with the weekly maintenance workflow for Claude Code Action is clutter. It's set up to open a separate issue for each problem, isn't it?**

It isn't. The example prompt in the "Scheduled Repository Maintenance" workflow, from the solutions guide in `anthropics/claude-code-action`, tells Claude to create a single issue that summarizes any findings. There is one conditional extra: if critical security issues are found, Claude is told to comment on open pull requests as well. These two lines close the prompt:

```text
Create a single issue summarizing any findings.
If critical security issues are found, also comment on open PRs.
```

The guide describes the expected output as a weekly maintenance report delivered as a GitHub issue.